Regression predictions belong in any proposal to remove a block from a Claude app's prompt during eval hill-climbing, the loop of editing the app and rerunning a fixed eval. The proposal names the cases expected to get worse, alongside those expected to recover. The reason is a blind spot in transcripts: they show what a block makes the model do, but not what it prevents or enables without visible action. A deletion argued from transcripts alone can miss that hidden work.